Silence on the primary thread of a Claude Managed Agents session with async tools (beta) can mean that another thread has read a script's output and is waiting instead of answering. A single server reminder to reply is possible, at the price of one more model request. An earlier message is allowed, but the final reply has to wait for that other thread's turn to end. This is how a subagent reports back to the primary thread.